**Briefing Memo Versus Data Terminal: Formatting the Sales/BD Tear Sheet**

The S&P Global plugin's tear-sheet skill (anthropics/financial-services repository) supports four audience types. The Sales/Business Development version is meant to be the warmest and most readable of them. Its content is still rigorous, but its look should resemble a briefing memo and not a data terminal. The table sets each formatting choice beside its stated aim.

| Element | What the template asks for | Aim |
|---|---|---|
| Body text | Full 9pt (size: 18), no compression | Readability over density |
| Line spacing | 1.15x on body paragraphs | Whitespace as a feature, not waste |
| Company Overview and Strategic Priorities | About 40-50% of the page | The template's stated share for these two sections |
| Financial Snapshot | Visually compact, small and clean | Secondary prominence |
| Key Relationships | Consider two columns | Saves vertical space while descriptors stay visible |
| Conversation Starters | Indented block-style bullets | They stand out as the payoff of the document |

The 1.15x spacing is slightly more generous than the default. In the suggested two-column layout, Customers and Vendors sit on the left while Partners and Competitors sit on the right, and the descriptors are the short notes that explain each relationship.

The choices differ in direction. The Financial Snapshot is kept compact and the relationship lists may be arranged to save height, while body text is left uncompressed. Conversation Starters, the suggested questions a rep can raise with the prospect, receive bullet styling that sets them apart visually.